Volunteers at a food bank use a grant-finding agent built on Claude, and they often give up before it returns its list of funders. The developer's fix so far is a kill switch that throws the unfinished work away.

Two changes to the agent's input target this problem. The first is to tell the agent that time matters. The second is to show it the elapsed time on every request, so each turn carries a current clock reading. Together they are meant to make the agent finish sooner and cost less.

The changes are a tradeoff and can lower quality. In Anthropic's measurement on the DRACO research benchmark, a Claude Opus 5.5 agent at `medium` effort lost 4.1 points of average score. The developer should score a set of real grant searches with and without the changes before shipping them.